The Claude Academy connector shows learning items from academy.claude.com as interactive cards in apps that support them, but only some content runs inside the card. Most exercises do, in recent versions of the Claude desktop app or in recent versions of Chrome on a computer. Four kinds of content open outside the card: videos, quizzes, quick checks, and members-only lessons.